**Q: I'd like to see what a finished approval letter looks like before drafting ours. I think the Prior Authorization Review skill ships with a sample?**

It does. The Prior Authorization Review skill in Anthropic's anthropics/healthcare repository provides a sample approval letter format in the file `Medicare_PA_Approval_Letter.pdf`, located in `prior-auth-review-skill/assets/`. The sample is a PDF, while the supported formats for custom templates are text-based: plain text (`.txt`), Markdown (`.md`) or any other text-based format. Once you've looked at it, write your own approval template with placeholders such as `[AUTH_NUMBER]`, and save it under a name containing "approval" or "approve", such as `medicare_approval_letter.txt`.